**"File is too large to read as an image" in Claude Code**

The Read tool in Claude Code loads at most 128 MB from an image file. For a larger file it reads nothing and returns this result to Claude:

```text
File is too large to read as an image (the limit is 128MB): <path>. If it is an image, resize it or export a smaller copy, then read that.
```

If Claude goes on to resize the image or read a smaller copy, do nothing. If it stops, export a copy under 128 MB yourself, for example at a lower resolution, and point Claude at it.